**Security posture page: protective refusal of attestation saves**

The Security posture page in claude.ai is where members attest on controls, and it declines certain saves by design. If saving an attestation might delete a comment that is hidden from the member, the page refuses the save. The chosen value makes no difference: picking a new value and renewing with the current value both meet the same refusal. The page can also refuse saves for other causes, and those come with other messages.